**Q: Our evals on Claude Opus 5.6 miss the bar on a few hard reasoning tasks. Switch to Claude Fable 5.2 right away?**

Try a higher effort level on Claude Opus 5.6 first. Opus 5.6 is built for long-running agentic coding and knowledge work, and it is the recommended starting point for most workloads. Claude Fable 5.2 is the model to choose in two situations: the work involves demanding reasoning or long-horizon agentic tasks, or your evals on Opus 5.6 still fall short after you raise effort. If the higher setting doesn't close the gap, moving to Fable 5.2 is the recommended step.

One check applies to both models. An organization that uses zero data retention should review the data retention requirements before choosing Claude Opus 5.6 or Claude Fable 5.2.